**Q: Which icon set does Canopy use, and how do you tell an Epic from a Story at a glance?**

Lucide React is the icon library named in the Canopy build plan, the file `prompts/canopy/BUILD_PLAN.md` in Anthropic's archived `riv2025-long-horizon-coding-agent-demo` repository. Icons in the JIRA-like app default to 20px, with 16px as the small size and 24px as the large size, and the stroke width is 2px.

Issue types are shown as custom colored circles carrying either the type's initial or a specific icon. The listed icons are a lightning bolt for an Epic, a bookmark for a Story, a bug icon for a Bug, a checkbox for a Task and a smaller checkbox for a Sub-task.